**Q: I'm curious how Anthropic's own people used artifacts in Claude Code. What did they mostly do with them?**

Anthropic reported in June 2026 that debugging was one of the most common use cases in its internal testing of artifacts, the live web pages that Claude Code builds from a session's work. In its typical example, an engineer starts an incident investigation before standup. Claude Code works through the logs and publishes a page with a timeline, the suspect commits and an error-rate chart, and she shares the link from the page header. By the time standup begins, the page has been republished twice with the latest information. Anthropic says that team members and stakeholders then look at the same view with the same context, so no one has to "walk us through what the agent found."